**Q: What's the safe way to get a Claude for Government tenant administrator with no organization into one?**

Add a sign-in rule for the administrator's email domain, have them sign out and back in, and then remove the rule. Alternatively, contact Anthropic to place them.

Remove the rule promptly, because while it exists it covers everyone on that domain who signs in. A person with no account gets one in the rule's organization, and a member of another organization whose account your directory doesn't manage is moved into it. Removing the rule afterward reverses neither effect. A provisioning rule (one that matches directory groups synced over SCIM) won't work here, because it doesn't place an account that is in no organization.